**Why a device policy is missing from a Claude Code cloud session**

An administrator may push an MDM profile or a `managed-settings.json` file to every laptop and then find that a developer's cloud session ignores the rules. This is expected when the Claude Code session runs in an Anthropic-hosted environment, because those sessions don't read policy stored on a device. To govern them, the organization has to deliver its policy through server-managed settings, the mechanism in which Claude Code fetches policy rather than reading it from the developer's machine.